**Q: I'm writing up an internal cheat sheet for the Amplitude connector in Claude. I've got three tools for managing things and two for searching. Did I get the count right, and what are the exact names?**

Your count matches the connector's listing in the Claude marketplace. The three "manage" tools are `manage_amp_entities`, `manage_amp_events` and `manage_amp_properties`. The two "search" tools are `search_amp_data_taxonomy` and `search_amp_entities`.

All five use the short form `amp` after the verb. The word `entities` appears in both groups, once in `manage_amp_entities` and once in `search_amp_entities`, so take care to keep those two distinct on the cheat sheet. Together, the five tools are part of the 24 that the Amplitude listing names.